Code that walks many transcripts should store each cursor together with its session ID and sort direction. For local sessions (Claude sessions on users' machines), the Claude Compliance API binds every cursor to both, and a mismatch on either one is rejected with a 400 invalid-cursor error. The endpoint, open to Claude Enterprise organizations, pages the same way as the local session list: read `next_page`, then pass it as `page`. Messages run oldest to newest by default. To see the newest messages first, begin a separate walk with `order=desc`.